Reviewing past calls is possible, but making or taking them is not, for an AI assistant using this Claude marketplace connector. The assistant may look at call history and read text transcripts of finished calls, since call access is read-only. Placing, answering and ending calls, and producing audio or synthetic speech, are all excluded, because voice is not part of the Inkbox connector.